Two subagents sharing a name in one directory, an invalid settings file, an extension you don't use, an unhealthy installation, or checked-in `CLAUDE.md` text that Claude could work out from the codebase itself: a single in-session checkup in Claude Code looks for all five. It suggests fixes for what it finds and requests your approval before applying them. You start it by typing `/doctor` in a session.